Usage for each customer stays separate in Linked billing (beta, Claude Platform OAuth) even though your own operator service account sends all the traffic. Each request names a user profile, the record you created for that customer's Claude organization, and the request is counted in that profile's usage regardless of which side is charged. Pass the profile ID through your SDK's user profile parameter and the SDK adds it for you. On the wire, the ID travels in the `anthropic-user-profile-id` header.